The Access Transparency transparency log, a beta feature of Anthropic's Compliance API, is an append-only, cryptographically signed record of two event types: `anthropic_access` and `cmek_preserve`. These are the Access Transparency events. Each event of either type that is recorded for the organization after its log was created is appended to the log.